# Troubleshooting: Cowork behaves differently after Claude Desktop v1.44121.1

Three changes to Cowork in Claude Desktop v1.44121.1 (2026-09-02) can look like faults to someone used to earlier versions. Each entry below gives the symptom, the cause and the response.

**Symptom: a sharing option for a live artifact has disappeared.**
Cause: this version made live artifact sharing follow the organization's Artifacts setting and its sharing policies. Members stopped seeing any sharing option that their organization had turned off.
Response: check the organization's setting and policies before reporting a bug. An artifact that was already shared keeps two actions, Copy link and Unshare, so its link can still be copied and its sharing can still be withdrawn.

**Symptom: a skill was updated with no confirmation dialog.**
Cause: updating a skill from a file card or from a skill proposal was changed to apply in one step. A toast, meaning a brief on-screen notice, offers Undo in place of the former dialog.
Response: choose Undo on the toast if the update was unwanted. A confirmation still appears in some places, and there the Update button is the pre-selected action, so read the dialog before accepting it.

**Symptom: Claude says that web fetch isn't available and makes no further attempts.**
Cause: the release changed what happens when web fetch isn't available for the organization. Claude previously retried and reported failed fetches. From v1.44121.1 it states the unavailability instead.
Response: treat the message as a statement about the organization's access to web fetch, and do not read it as a report that one particular page failed to load.